**Q: We turned on Chat and Cowork unified last month, and since then the `anthropic-skills` numbers in our plugin report have dropped a lot. Have people stopped using skills? I'm about to tell my manager that adoption fell.**

Check before reporting that, because this row can fall even when skill use doesn't. In the Claude API's Get Plugin Usage endpoint (`GET /v1/organizations/analytics/plugins`), `anthropic-skills` collects skills that the Claude desktop app adds to some of the Cowork and Claude Code sessions it runs. Skills used in chat or in cloud sessions almost never add to it.

After Chat and Cowork unified (Cowork's features inside claude.ai chat) is turned on, work can move to chat or cloud sessions, and the row shrinks accordingly. Query the `/skills` analytics endpoint to track skill use.